**How Anthropic indexes content for search**

To give users relevant and accurate search responses, Anthropic has a robot travel the web and analyze what it finds. A site's content is indexed for search optimization only if that robot has not been disabled there, and its name is Claude-SearchBot. Owners who shut it out should expect a possible cost: their site may show up less often, and less accurately, in the search results that users receive.